Growth data, reviews and competitor news can explain each other when read together. If more customers go quiet as a competitor opens a new location, the churn has a named cause. If win rate falls despite strong lead volume and reviews complain about response time, both signals tell one story. A rival's price move against a thin-margin product calls for a decision, and slipping sentiment with steady revenue warns of an effect on revenue two months out. Anthropic's Small Business plugin lists these patterns in the merge step of its `marketing-monday` skill.